After thirty years in another trade, a retired machinist is learning to program and wants to know whether a beginner of his age is welcome around anthropics/claude-code-playground, the Anthropic DevRel team's GitHub repository of Claude Code setups, skills and demos. The pledge that opens its Code of Conduct covers his case. Members, contributors and leaders pledge to make participation a harassment-free experience for everyone, regardless of age, body size, visible or invisible disability, ethnicity, sex characteristics, gender identity and expression, level of experience, education, socio-economic status, nationality, personal appearance, race, caste, color, religion, or sexual identity and orientation. Age, education and level of experience are all named there. The same people also pledge to act and interact in ways that contribute to "an open, welcoming, diverse, inclusive, and healthy community."